`AnthropicAWS`, `AnthropicBedrockMantle` and `AnthropicBedrock` are SDK clients for Claude on AWS, and each targets a different offering:

- `AnthropicAWS` is for Claude Platform on AWS and is in beta.
- `AnthropicBedrockMantle` is for Amazon Bedrock `bedrock-mantle`.
- `AnthropicBedrock` is for Amazon Bedrock `bedrock-runtime`, where the Bedrock SDK is also an option.

Anthropic operates the first offering, and AWS operates the two Bedrock offerings.